**"Testing Guide for Beta Testers" template**

"Testing Guide for Beta Testers" is a Markdown template supplied by the plugin-dev command-development testing guide (anthropics/claude-plugins-official) for user acceptance testing of a Claude Code slash command. It sets three scenarios, each rated 1-5: basic usage for clarity, use with arguments for usefulness, and an invalid-input error case for its error message. Four feedback questions follow: whether the command was easy to understand, whether the output met expectations, what the tester would change, and whether they would use it regularly.

```markdown
3. **Error case:**
   - Run: `/my-new-command invalid-input`
   - Expected: Helpful error message
   - Rate error message: 1-5
```